**What does the cost figure on the Risk detection page represent?**

*I'm an admin on self-hosted Claude Managed Agents and there's a cost shown on the Risk detection page. I've been reading it as a month-to-date total. Is it?*

That figure isn't a monthly total. The **Risk detection** page shows administrators the cost of the last completed check. If only the first check has finished, the number reflects its review of sessions from the last 28 days. Once a daily check completes, the number reflects that check's review of sessions that were new or changed since the check before it. The charges themselves come from your server's inference provider, which bills you for the Claude Haiku 5.5 calls that the reviews make.